**Deleted plugins that still appear on a Claude Tag Bundle**

Someone deleted a plugin last week, and its ID is still in the Bundle's list. That is expected in the beta Claude Tag API for Claude Enterprise organizations. Plugins withheld by content scanning or hidden with their marketplace stay listed too, though they no longer load. So do plugins later hidden from members and claude.ai entries that aren't plugin IDs. None needs filtering out, since an update takes them back as they are. The unpaginated read behind this behavior is Get Bundle Plugins.